Questions about how a Claude project's cloud threads get GitHub access, or about auto-fix on their pull requests, lead back to one underlying piece. In Projects (public beta for Pro, Max, Ultra, Team, and Enterprise plans), Claude hands each task to a thread, and threads run in parallel. Some threads can run on your own computer if you allow it. Each of the rest has a session behind it that brings its GitHub access options and pull request auto-fix along. That piece is the Claude Code cloud session.